A student has cloned Anthropic's anthropics/commerce-agents repository and wants to get the back end for the hosted merchant agent running on her laptop tonight. The piece she needs is merchant-mcp-server, started with one command:

```bash
python merchant-agent/managed-agents/merchant-mcp-server/merchant_mcp_server.py
```

It listens at `127.0.0.1:8201/mcp` and serves the retail example's mock merchant by default, so she needs no real store. Configuration comes from six environment variables: `MERCHANT_MCP_HOST`, `MERCHANT_MCP_PORT`, `MERCHANT_MCP_MERCHANT_ID`, `MERCHANT_MCP_OPERATOR`, `MERCHANT_MCP_SESSION_ID` and `MERCHANT_MCP_MEMORY_FILE`. The merchant ID and operator variables set the one store and one operator that the reference server acts for. If she changes the host, she should know that the server refuses anything other than loopback unless a separate flag states that an authenticating gateway is in front.